**Stop reason `requires_action` and the session tool runner**

`requires_action` is what a traced Claude Managed Agents turn stops with when the model asks for a custom tool. The work then moves to your application. The Anthropic SDK's session tool runner executes the tool, which OpenTelemetry records as a span named `anthropic.custom_tool_use` plus the tool name, such as `anthropic.custom_tool_use list_issues`. Next, the runner calls `sessions.events.send` with the result, and that request begins a fresh `anthropic.session.turn` span.